The Code w/ Claude 2026 Tokyo session by Ilham Firdausi Putra (Pasal.id) covers an Indonesian legal platform built with Claude Code at the Claude Code Hackathon. As the session's description tells it, the platform went from an idea to 1M+ structured articles, and it also received national press coverage.